**What does Thomson Reuters mean when it talks about "trusted AI" in connection with Anthropic?**

Thomson Reuters named three qualities in its statement on Anthropic's Claude for legal teams page. In professional settings, it said, trusted AI means AI "grounded in authoritative content, validated for accuracy, and built with security at its core." The company argued that the future of AI will be defined by whether results can be trusted, and not by where the work happens. It called this the next frontier of trusted AI and said that it is leading there through its work with Anthropic. That claim of leadership is Thomson Reuters' own.